# Decision Guide: Where Each Fact About an MCP Tool Belongs

A developer building an MCP server should record four things for every tool so that Claude does not have to guess: what it does, when to use it, what it can't do, and which values each input expects. In the MCP Python SDK, where a tool is a Python function, each fact has a place.

**Is the fact about the tool as a whole?** Put it in the docstring, the triple-quoted text at the top of the function. A room-search tool that doesn't check equipment says so there.

**Is the fact about one input?** Put it in that input's type hint. Wrap the type in `Annotated` and attach a Pydantic `Field` with a description. The underlying type does not change, and Claude sees the description next to it in the tool definition.

**Does the input have a unit or a format?** Take particular care and spell it out. A duration could mean minutes or hours. A price could be in dollars or cents. A country could be a name, such as Germany, or a code, such as DE.

**Does the input have a lowest and highest valid value?** Add `ge` for the minimum and `le` for the maximum, both in the same `Field` as the description. The limits become visible to Claude, and the SDK rejects anything outside them.

This tool applies these choices to its docstring and its `hour` input:

```python
from typing import Annotated
from pydantic import Field

@mcp.tool()
async def find_available_rooms(
    day: date,
    hour: Annotated[
        int,
        Field(ge=0, le=23, description="Start hour on a 24-hour clock (2 p.m. is 14)."),
    ],
    people: int = 1,
) -> dict[str, Any]:
    """Find rooms that are available for one hour and seat enough people.

    It returns each room's ID, name, and seat count but no equipment details.
    """
    ...
```

The `day` and `people` inputs would be described in the same way.